**Tearing down a display connection that a tool call may still need**

A screenshot or click from Claude could still be working against the desktop when your program starts to shut down, so the display connection has to be the last thing closed. A driver for the beta computer toolset in Anthropic's TypeScript SDK achieves this by calling into the base class, `BetaAbstractComputerToolset20260801`, before touching its own display wrapper. The line that does it is `await super.close()`, placed at the top of the `close` override.

```typescript
override async close(): Promise<void> {
  await super.close();
  await this.display.close(); // your desktop wrapper, last
}
```